A data engineer, Sam, gives Claude Code a long cleanup job and spends the afternoon approving prompts. By the fortieth one he has stopped reading them, which defeats their purpose.

Claude Code's `auto` permission mode is best for long tasks and for reducing this kind of prompt fatigue. It runs everything with background safety checks: a classifier model reviews actions instead of Sam, so the job can continue without him answering each request.

```bash
claude --permission-mode auto
```

Auto mode requires a supported model, and an organization can turn it off. It needs no isolation, though a sandbox or container adds defense in depth. Sam may still see an occasional prompt, because certain actions aren't auto-approved in any mode, such as a question Claude asks through the built-in `AskUserQuestion` tool.